**I assumed every platform puts the snapshot date in IDs for older Claude models, the way the Claude API does. Am I wrong?**

Yes, for three platforms. Amazon Bedrock (`bedrock-mantle`), Claude Platform on AWS and Microsoft Foundry list Claude models from before the 4.6 generation by an ID that has no date in it. Each of them has a model table showing the ID to use, so copy the value from there.

Elsewhere the date does appear. Claude Haiku 4.5 is `claude-haiku-4-5-20251001` on the Claude API and `anthropic.claude-haiku-4-5-20251001-v1:0` on Amazon Bedrock (`bedrock-runtime`). The two Bedrock endpoints differ on this point, so note which one you're calling.